The Benevity connector can support corporate giving research in Claude by searching Benevity's database of verified nonprofit organizations. One example prompt is "Find verified nonprofits focused on STEM education for workplace giving programs". The connector is available on Pro, Max, Ultra, Team, and Enterprise plans, and it covers research only, so donations cannot be made through Claude.